Organization webhook endpoints, a beta Claude API feature for webhook endpoints that belong to an organization instead of a workspace, are turned on by Anthropic for each organization separately. Until that has happened for a given organization, its calls to `GET /v1/organizations/webhooks` return `404`. Sending the required header `anthropic-beta: webhooks-2026-10-07` does not change that result. The feature is also unavailable to organizations with HIPAA readiness enabled.